**Field guide: three attributes that tell you what really happened**

Resources in the Anthropic Terraform provider report some values back to you. Three of them deserve a careful reading.

**`workspace_ids` on `anthropic_federation_rule`.** This list limits where the federation rule is enabled only when `applies_to_all_workspaces` is `false`. With that flag set to `true`, the rule is enabled in every workspace regardless of the list's contents. The list can also grow without your configuration changing. When a colleague enables the rule in an extra workspace outside Terraform, an ordinary `terraform plan` reports no changes and Terraform leaves the rule enabled there. Only `terraform plan -refresh-only` shows the added workspace, and only until the next `terraform apply`, which saves the new list in state. After that apply, no plan shows the difference.

**`latest_version_id` on `anthropic_skill`.** A skill is a folder of files that agents use, and every apply that changes one of those files publishes a new version. This attribute shows the newest. Two edits don't add a version to the history: a new `display_name`, or a new `name` in `SKILL.md`, replaces the skill and deletes every version it had. Turn off `deletion_protection` before either edit, because a plan that replaces a protected resource fails.

**`status` on `anthropic_beta_deployment`.** This attribute is read-only. It shows `paused` after a run fails in a way that a retry can't fix, for example because the deployment's environment or vault was archived or deleted. The API does the pausing, and `paused_reason` explains why. Terraform never resumes the deployment for you, so repair the cause first and then unpause the deployment yourself.